A mystery field turns up in the logs of a physics-problem solver. The app runs on Claude Sonnet 4 with step-by-step reasoning enabled, and each reasoning block carries readable text plus a long unreadable string. The developer suspects an encoding bug and starts writing a decoder.

There is no bug. Anthropic launched Claude Opus 4 and Claude Sonnet 4 on May 22, 2025, both with extended thinking, the capability in which Claude reasons before answering. By default, extended thinking in Claude 4 models returned a summary of Claude's full thinking process. The full thinking was encrypted and returned in the `signature` field of the `thinking` block.

The readable text in the logs is therefore the summary, and the opaque string is the encrypted full thinking. The app can show students the summary, labeled as a summary and not as a complete transcript.